**How do I kick someone out of an RBAC group through the Claude API?**

Use the Remove RBAC Group Member endpoint, which the Claude API reference lists among its beta organization endpoints. It takes one User out of one RBAC (role-based access control) Group:

```
DELETE /v1/organizations/rbac_groups/{rbac_group_id}/members/{user_id}
```

Put the group's ID and the user's ID in the path. Two conditions apply. First, the RBAC Groups API is offered only to Claude Enterprise organizations. Second, the endpoint can't change the membership of a group that your identity provider provisioned, meaning a group whose source type is `"scim"`.